**Annotated log: provisioning Slack channels with the Claude Tag API**

These lines come from a team's own provisioning script, which prints the status, error code, and message of each failed setup request. The script calls the Claude Tag API, a beta limited to Claude Enterprise organizations. A setup request first sets a channel up and then applies its settings.

```text
#design   400 slack_channel_set_up_settings_refused
          settings.model: must be a model the organization is offered
#infra    404 slack_channel_set_up_environment_not_found
          settings.environment_id: names no environment the organization can use
```

**The `#design` line.** This channel was new, and the API rejected one of its settings. The message follows the pattern `settings.{setting}: {reason}`, so the text before the colon points at the model setting. `#design` is now set up, but it has nothing stored, including any other settings in the same request. After choosing a model that the organization is offered, the team can either change the channel's settings or send the setup request again.

**The `#infra` line.** A `404` here doesn't mean the channel is missing. The environment named in the request wasn't found, and the new channel remains set up with nothing stored. The same two recovery routes apply once the environment setting is corrected.

**What a rerun will print.** Both channels now count as already set up. A setup request on such a channel acts as an update, so any further failure is reported with an update's errors. Log filters that watch only for the codes above would miss those. After a refused request of that kind, the channel keeps whatever it had stored. The one caveat is the reply mode exception, which applies after a `409`.